**After the `demand-received` skill finishes triaging a demand letter, where does the letter actually go?**

It goes down one of four paths. `demand-received` is the skill in the litigation-legal plugin of Anthropic's claude-for-legal repository that triages an inbound demand letter. In its last workflow step, Step 7 (Hand off), Claude routes the demand based on two inputs: the recommendation from the triage and the user's confirmation.

The four paths are:

1. Create a matter, which hands off to `/matter-intake`.
2. Counter-respond with an outbound demand, which hands off to `/demand-intake`.
3. Link the demand to an existing matter in the portfolio log.
4. Leave the demand standalone, with no change to the portfolio.